Does handing work to a cheaper model beat simply lowering effort on some tasks? On Anthropic's 134-task coding benchmark on Claude Managed Agents, no clear gain appeared. At equal cost, Claude Opus 5.5 orchestrating Claude Haiku 5.5 subagents came out 1.1 percentage points ahead with no added prompt and 0.5 ahead with the delegation prompt, but each margin's interval spans zero. The yardstick was a computed straight line, never actually run, that represents routing some tasks to Claude Opus 5.5 at `low` effort and the rest to `medium`.